**Live sharing in Claude Data**

Live sharing is a beta feature of Anthropic's Claude Data. With it, colleagues see up-to-date numbers when they open a shared dashboard, even if they don't have access to the connectors that keep that data current. The access it grants is limited: viewers see the results of the queries the sharer has approved, and they can't run other queries with the sharer's access.